**Node service, `toolRunner`, and a rule that any tool failure must end the run immediately. How?**

Inspect the results inside the `for await` loop and throw. The TypeScript SDK's tool runner (beta) passes tool errors to Claude by default, but `runner.generateToolResponse()` returns the tool results before they're sent. Call it when `message.stop_reason === "tool_use"`, confirm that `content` isn't a string, and look for `tool_result` blocks with `is_error` set:

```typescript
for await (const message of runner) {
  const toolResultMessage =
    message.stop_reason === "tool_use" ? await runner.generateToolResponse() : null;

  if (toolResultMessage && typeof toolResultMessage.content !== "string") {
    for (const block of toolResultMessage.content) {
      if (block.type === "tool_result" && block.is_error) {
        throw new Error(`Tool failed: ${JSON.stringify(block.content)}`);
      }
    }
  }
}
```

Throwing stops the loop. Replacing the `throw` with `console.error` logs the failure and lets Claude handle it.